Rehearsing for a leadership meeting, an IT director named Kwame hits a choice in his Claude deployment plan that he can't justify. He remembers making it, but not why.

Every decision in a Claude Enterprise rollout should trace back to the organization's written rollout objective. Pluto, the example company in Claude Academy's Claude Enterprise course, shows the pattern. Its objective is to have every business unit using Claude in daily work by the end of the quarter, measured as weekly active usage in each unit, without a single security escalation from Payments & Trust. Each of Pluto's five decisions is read against that objective.

Kwame's answers can differ from Pluto's, since his organization has its own characteristics. He traces each difference to his own objective, and the decision he finds hard to explain gets a second look before he shares it with stakeholders.